**Aren't projects walled off from my other notes?**

*I was sure project memory in Claude Desktop on third-party (3P) was fully isolated, but Claude recalled something from my general notes while working in a project. Bug?*

That's the default in version 20.10192.0 or later. A project shares memory with your chats and tasks outside it, scheduled tasks included. Inside the project, Claude can read your outside memory, and outside the project, it can read the project's memory. In both directions Claude only reads the notes and doesn't change them.

There are two exceptions. Claude reads only the project's memory in a project chat, and also in a project's Chat conversations in Claude for Government. To stop the sharing for one project, open its page, click the **Memory** row, and turn off **Use account memory**.